**Copy and store the secret** is the final step when a Claude Enterprise organization creates an Enterprise Admin API key in claude.ai. The page displays a value beginning with `sk-ant-api01-`, which is the credential that your program sends. Copy it and save it in your secrets manager right then, because claude.ai shows the full secret only once.